# Case history: one support agent, four configurations

A software vendor's agent on Claude Managed Agents (beta) changed shape as its job grew. Two terms matter throughout. A roster (`subagents.predefined_agents`) is a list of agents to delegate to, and dynamic workflows (`workflows`) let the agent run many agents in phases in the background. Both live in the `multiagent_20261001` block, which Amazon Bedrock does not take.

**Stage 1: direct answers.** The agent replied to one customer question at a time from a short product guide. No fan-out was needed, so it had neither a roster nor workflows. The same choice fits any simple or single-step agent.

**Stage 2: heavier reading.** Answers began to require reading long manuals. The agent still took one question at a time but passed the reading to copies of itself. That arrangement uses a roster with workflows disabled.

**Stage 3: a requested team.** The product owner asked for a billing specialist and an integrations specialist, each with its own system prompt and tools. Handing well-scoped tasks to specialists or cheaper workers is what a roster is for. A team that the user asks for also gets workflows enabled, unlike the self-copies of stage 2.

**Stage 4: bulk work.** A request arrived to categorize 300 archived tickets. A session holds 25 child threads at once, so the roster would have needed batches, and a task of that size always calls for a workflow run. Runs suit many-piece work, parallel work and long tasks that should finish sooner. Each agent in a run uses tokens, so sessions carried a budget.